**The resume notice in the Claude Code terminal**

The resume notice appears when you resume a conversation in a terminal while that conversation is still open in the desktop app or in another terminal. Claude Code added it in version 2.1.354, released December 21, 2026. The reason for the notice is that the two open copies can't see each other's work.